The motion-title-cards component is one of two parts of Video Generator, a MegaScenes plugin in the Claude marketplace. Its description says when it applies and what Claude is to do: "Use when the person wants animated text cards as a finished MP4: render their supplied titles and supporting sentences with MegaScenes and give them the file link." The person provides the wording, and Claude returns a link to the file.